**Structured git and pull request results from Bash (TypeScript Agent SDK)**

Git activity from a `Bash` call comes back as typed data. A commit has a `sha` and a `kind` of `committed`, `amended` or `cherry-picked`. A push names its `branch`. A branch operation gives a `ref` that was `merged` or `rebased`. A pull request has a `number`, an optional `url`, and an `action`: `created`, `edited`, `merged`, `commented`, `closed`, `reopened`, `ready`, `draft`, `auto-merge-enabled` or `auto-merge-disabled`. The `reopened` value, reported for `gh pr reopen`, needs Agent SDK v0.3.234 or later. All of this lives under the optional `gitOperation` object of `BashOutput`.

```typescript
import type { BashOutput } from "@anthropic-ai/claude-agent-sdk/sdk-tools";

function prAction(out: BashOutput) {
  return out.gitOperation?.pr?.action;
}
```